**Q: I've registered plenty of Entra apps, but the Claude Office add-in wants two redirect URIs and one has an odd `brk-multihub` scheme. What is each one doing?**

A: They serve different Office hosts, as the claude-for-msft-365-install plugin explains. The URI `brk-multihub://pivot.claude.ai` is used by the NAA (nested app authentication) broker, which handles sign-in in desktop Office and Outlook web. Leaving it out causes `AADSTS50011` at sign-in. The URI `https://pivot.claude.ai/msal-redirect.html` is the single-page application (SPA) fallback for Excel, Word and PowerPoint on Office for the web, because those hosts don't inject the NAA bridge. Your own Entra app needs both, each added under the SPA platform.